Consider this fragment of a Claude Code Analytics API record:

```json
"edit_tool": {
  "accepted": 45,
  "rejected": 5
}
```

The user ruled on 50 Edit tool proposals and approved 45 of them, which is 90 percent. That figure, accepted proposals over accepted plus rejected, is the tool acceptance rate. Repeat the division separately for MultiEdit, Write and NotebookEdit, since the rate is defined per tool type.